The Batch API, the Files API (beta) and the Skills API (beta) are excluded on a HIPAA-ready API organization in two ways. They are not covered under Anthropic's Business Associate Agreement (BAA), and they are not accessible to HIPAA-ready API users. An application built on such an organization therefore cannot use any of these three parts of the Anthropic API.